**Q: We have one service on `claude-sonnet-4-5` and an older one on `claude-sonnet-4-20250514`. Both prefill the reply and set temperature. What should we expect on Claude Sonnet 5.6?**

Both of those habits need to go. Coming from Claude Sonnet 4.5 or Claude Sonnet 4, these Messages API settings return errors on Claude Sonnet 5.6 (`claude-sonnet-5-6`):

* Thinking budgets
* Sampling parameters: `temperature`, `top_p`, and `top_k`
* Prefill, meaning `messages` ends with a prefilled assistant turn
* Forced tool use, meaning a tool choice of `any` or `tool`

The biggest change for either service is that thinking, the model's reasoning before it answers, is always on in Claude Sonnet 5.6, including in requests that don't ask for it. For budgeting, the price per token is lower than on both older models, but identical text yields about 30 percent more tokens.